When the Anthropic Terraform provider looks up a Managed Agents agent on Amazon Bedrock, the `anthropic-beta` header always carries `managed-agents-2026-04-01`, along with whatever the provider-level `betas` setting holds. To send further header values on top of those, list them as strings in the optional `betas` argument of the `anthropic_beta_bedrock_agent` data source.

```hcl
data "anthropic_beta_bedrock_agent" "with_betas" {
  agent_id = "<agent ID>"
  betas    = ["<beta value>"]
}
```